# Agreement and non-agreement: a comparison

Before the `/pre-meeting` skill of Anthropic's Claude for Financial Advisors plugin saves a new portfolio to an analytics platform (BlackRock Advisor Center, for example), it needs the advisor's agreement. The skill defines that as the advisor's own words, in the current conversation, agreeing to a save in the platform.

| What the advisor did | Agreement? |
|---|---|
| Said yes to the save request | Yes |
| Picked the option to save a new portfolio when asked which one to use | Yes |
| Agreed the same way earlier in the conversation in `/portfolio-rebalance-review`, including accepting its current-against-proposed comparison | Yes |
| Volunteered it: "save whatever Advisor Center needs" | Yes |
| Said yes with a condition Claude can meet, such as a proxy or an exclusion | Yes, with that condition |
| Said yes on a condition Claude can't meet, such as deleting it afterwards | No; Claude says in a line that it can't |
| Asked for the prep | No; ask |
| Said "go ahead" before being asked, without mentioning saving | No; ask |
| Requested risk or stress figures before learning they need a save | No; ask |
| Left a standing instruction in their settings | No; ask |

Once the question has been put, two replies are handled identically: a no, and an answer that deals with the other questions in the message and skips the save. In either case nothing is saved and the analytics do not run. Repeating the question would be a second request, so the skill tells Claude not to raise it again in that conversation, in `/pre-meeting` or in `/portfolio-rebalance-review`.

The prep document is then written exactly as it would be with no platform connected. It carries no "pending" marker, no gap line and no figure computed as a substitute, and no further reads are put on the menu.